**When "Refine with Ultraplan" was hidden, and when web setup stopped being needed**

Users whose org or auth setup had no way to reach Claude Code on the web stopped seeing "Refine with Ultraplan" in plan mode as of Claude Code 2.1.101 (April 10, 2026). That version also removed the need to complete web setup before using remote sessions, since a default cloud environment was created automatically. The automatic creation applied to remote-session features, among them `/ultraplan`.